**Can I request remote sessions updated between two timestamps?**

*Q: I've built plenty of windowed exports with a `gte` and `lt` pair. I expect `updated_at.gte` plus `updated_at.lt` to work on the Claude Compliance API remote session list too. Does it?*

It does not. `GET /v1/compliance/apps/sessions/remote` offers only lower bounds on update time: `updated_at.gte` and `updated_at.gt`. The upper bounds `updated_at.lt` and `updated_at.lte` are not available.

There is a second condition too. Any `updated_at` filter needs `order_by=updated_at`, so it can't be used in the default order. The related 400 `invalid_request_error` says:

```text
updated_at filters require order_by=updated_at, which takes updated_at.gte and updated_at.gt.
```

Send `order_by=updated_at` with a lower bound and no upper one.